**Three layers of a form-processing Agent Skill, and what each must explain**

Information in an Agent Skill on Claude Platform reaches Claude at different moments, so each layer has its own documentation job.

**Layer 1: metadata.** The `name` and `description` are what Claude consults to determine whether the current task should trigger the Skill. Both the Skill's function and the occasions for using it must be clear from them, which makes these short fields particularly critical.

**Layer 2: instruction files.** These tell Claude how to invoke bundled scripts. A referenced script can be run without its code entering context; `pdf/forms.md`, for instance, directs Claude to `python ./extract_fields.py <input.pdf> <fields.json>`, run from that file's directory, which means `pdf/extract_fields.py`. A "Utility scripts" entry supplies name, purpose, command and output shape:

````markdown
## Utility scripts

**analyze_form.py**: Extract all form fields from PDF

```bash
python scripts/analyze_form.py input.pdf > fields.json
```

Output format:
```json
{
  "field_name": {"type": "text", "x": 100, "y": 200},
  "signature": {"type": "sig", "x": 150, "y": 500}
}
```
````

**Layer 3: the scripts.** Configuration values in the code carry their own justification, as in this Python:

```python
# HTTP requests typically complete within 30 seconds
# Longer timeout accounts for slow connections
REQUEST_TIMEOUT = 30

# Three retries balances reliability versus speed
# Most intermittent failures resolve by the second retry
MAX_RETRIES = 3
```

Bare values such as `TIMEOUT = 47` or `RETRIES = 5` are "voodoo constants," a term tied to Ousterhout's law. When the author cannot say what the right value is, Claude has no basis for determining it either.